A construction management firm runs a script that prepares Claude in a Slack channel for each new building site. The counter on the developer's report shows twice as many setups as there are sites. One site also shows setup events although the script logged a setup error for it.

Both results are expected from the Activity Feed. A Claude Tag API request (beta, Claude Enterprise organizations only) that sets a channel up records both setup events: `ccr_agent_created` and `ccr_agent_slack_binding_created`. The second marks the channel being tied to its Slack IDs. Counting one of the two event types gives one setup per request.

A request that returns a channel setup error also records both events, because it set the channel up first. The report should treat that site's channel as having been set up despite the error response.